The `tool_use_id` field of a `tool_result` block tells the Claude API which tool call the result answers. Its value is copied from the `id` of the matching `tool_use` block, the block in which Claude requested the call. With the Python SDK, where `tool_use` is one such block and `result` is the tool's output, the result looks like this:

```python
{"type": "tool_result", "tool_use_id": tool_use.id, "content": result}
```